OpenTelemetry traffic and other telemetry network traffic stay under Anthropic's key on Claude Platform, as do audit logs and the Activity Feed. This lets a customer with customer-managed encryption keys (CMEK) maintain compliance even if its key can't be used. Anthropic's key also encrypts OpenTelemetry destination settings, including the name, endpoint URLs, and request headers. The values of those request headers are write-only and never appear in API responses.